Marco maintains a mobile app whose helper code sits in a sibling folder called `shared`. On Monday he brought that folder into his Claude Code session; on Tuesday, after reopening the conversation, the extra folder was no longer part of it. Claude Code doesn't restore additional directories when a session is resumed with `claude --continue` or `claude --resume`. The `--add-dir` flag has to go on the resume command:

```bash
claude --continue --add-dir ../shared
```

It makes no difference how the directory arrived the first time. If Marco had typed the `/add-dir` command in the middle of the session, he would still pass `--add-dir` when resuming. He should leave the flag off only when reopening a background session that is still running, or resuming a stopped one by full session ID with `--bg`.